**Our legal department has several practice groups, and I'm new to Claude. Am I right that each group would want its own Skill?**

That matches how Anthropic describes it. Its December 8, 2025 article on how its legal team uses Claude says that different Skills serve different specialties, and it names four: employment, commercial, privacy and corporate. Skills are files containing instructions, scripts and resources that Claude loads dynamically when they are relevant to a task, packaging expertise into reusable workflows. The article gives two illustrations of this specialization: one skill can teach Claude to write like an employment lawyer, and another can teach it to format memos the way a product lawyer would.